**Q: I called StartRawRecording() in the Zoom Meeting SDK and it succeeded, but where's my MP4?**

There isn't one yet. As the Zoom plugin's meeting-bots guide explains, `StartRawRecording()` enables the flow of raw media and does not create a finished MP4 by itself. Your bot receives PCM audio and YUV video, and you still need to persist that data or post-process it with your own pipeline. If what you want is a Zoom-hosted MP4 after the meeting ends, the guide directs you to cloud recording settings, webhooks and the recordings REST API instead.